Tomás runs platform operations and sets up a new area in his company's Claude Console organization for every research group. He has been squeezing each group's cost center number into the name so that he can find it later.

The Admin API has a better place for that number. When it creates a workspace, the unit that partitions API keys, spend limits, rate limits, and usage reporting, it accepts `tags` holding your own metadata. With the Python SDK (`anthropic>=1.1.0`) and an admin credential:

```python
TEAM = "research-genomics"
workspace = client.beta.organization.workspaces.create(
    name=TEAM,
    tags={"team": "research", "cost-center": "4711"},
)
print(workspace.id, workspace.name, workspace.tags)
```

Tags come back on every read of the workspace, so later scripts get the cost center from the object itself. An API key scoped to a single workspace can't make this call.